Listing databases on Monday, an operator at a ski-resort concierge app finds an extra one whose name ends in `_restored`. A colleague checked a backup of self-hosted Claude Managed Agents on Friday, saw it load with no error, and went home.

That second database exists only for the test, and deleting it is the test's last step. On Kubernetes, a database administrator runs:

```sql
DROP DATABASE <database>_restored;
```

On Docker Compose, run this from the stack's Compose directory, leaving the variables for the container to set:

```bash
docker compose exec -T postgres sh -c 'psql -U "$POSTGRES_USER" -d postgres -c "DROP DATABASE ${POSTGRES_DB}_restored"'
```

Until it's gone, nobody should start a server on it. A server would rerun the backup's unfinished turns, call the inference provider and MCP servers, and could delete files stored through the Files API.